**Trying a different auto-compact window for one Claude Code session**

A user who wants a `500k` token auto-compact window for a single session, without touching what is stored in settings, can set it when launching Claude Code. The launch option is `--autocompact`, so the command reads `claude --autocompact 500k`. Passing `auto` instead of a token count is also valid, and any value that the `/autocompact` command takes works here too. Claude Code must be at v2.1.221 or newer for this option to be available.